To make memory files easy to scan and search, Claude is told to put terms in bold within the working-memory file CLAUDE.md and to lay the glossary out in tables. Two further rules apply: nicknames and alternate names must always be recorded, and files get lowercase, hyphenated names such as the sample `project-phoenix.md`. These are the conventions of the memory-management skill, a component of the productivity plugin in Anthropic's anthropics/knowledge-work-plugins repository on GitHub.